Step 6, titled Iterate, is part of the skill creation process described by the skill-development skill in Anthropic's plugin-dev plugin for Claude Code. Its workflow has four steps: use the skill on real tasks; notice struggles or inefficiencies; identify how SKILL.md or bundled resources should be updated; and implement changes and test again. The step observes that users may request improvements after testing, often right after using the skill, when they have fresh context of how it performed.